Anthropic Human Review can block a workspace save that selects customer-owned Amazon S3 storage for Enterprise Frontier Safeguards (EFS, in beta). The error says either that EFS needs Anthropic Human Review off or that Anthropic doesn't offer Human Review of data in your own storage, and in both cases the save changed nothing. Your organization needs Anthropic's approval to turn off Anthropic Human Review, and its policy must not require it.